Every laptop at an architecture firm accepts the in-house mail server without complaint, yet the firm's new self-hosted Claude Managed Agents server logs an error about it:

```
the certificate is signed by an authority this host does not trust
```

A certificate authority is the issuer that signs a certificate, and the one behind this mail certificate isn't trusted by the Managed Agents server. The developer has two options. One is to give the mail server a certificate from an authority that the Managed Agents server trusts. The other is to keep the firm's own certificate authority and set up the Managed Agents server to trust it. Running the `check-mail` command shows the same message. After either change, the Managed Agents server is restarted.